**Is the static bearer token key the preferred way to authenticate to Bedrock?**

*`inferenceBedrockBearerToken` looks like the easiest option for Claude Desktop on 3P. Any reason not to standardize on it?*

It is the simplest start, but it isn't the preferred credential. `inferenceBedrockBearerToken` is a string key, available since Claude Desktop 1.2581.0, that holds a static bearer token for Amazon Bedrock inference. The in-app configuration window calls it **AWS bearer token**. For providers that support profile or helper-script credentials, prefer those.

With Bedrock, both alternatives exist. `inferenceBedrockProfile` names an AWS profile, and `inferenceCredentialHelper` points to an executable that prints a Bedrock bearer token to stdout at runtime. The static token is a long-lived shared key, gives no per-user CloudTrail identity, and isn't recommended for broad rollout.